Users of native Claude Code builds with embedded search who wanted the dedicated search tools, Grep and Glob, once found that asking for them by name did nothing: the names were ignored without any message. Version 2.1.162 changed that behavior. From that release on, the tools are provided on those builds when they are explicitly listed in the `--tools` option.